**Q: What's a "render site" in Claude Code mods?**

It is an extension point in Claude Code's interface, a place where a mod (a plugin that hooks Claude Code events) can draw. Your `ui.render` hook learns which site it is dealing with from `e.component`, since every render site is one value of that field. `Pane`, `AbovePrompt`, and `Spinner` are examples.

Availability varies by app. `Pane` renders in the Terminal, the Desktop app, and the VS Code extension, whereas `Placed` is Terminal only and `Backdrop` is Desktop only. Some sites also need a minimum version.

For the fields a site passes in `e.props`, search the mods type declarations for the site's name and a colon, such as `AbovePrompt:`.